**Removing content the API can't decrypt from a Claude Code conversation**

Two commands get a Claude Code session past encrypted content that the Claude API refuses. `/rewind` returns to a checkpoint earlier than the turn that introduced the content, and `/clear` begins a conversation without it. Use one of them when a web search decryption error such as `Failed to decrypt web search result content` keeps appearing. They are also the fix for the one wording Claude Code doesn't recover from automatically, ``Invalid `encrypted_stdout` in `encrypted_code_execution_result` block``.